**`baa_confirmation_required` versus `workspace_policy_violation`**

`baa_confirmation_required` and `workspace_policy_violation` both trace a failed Admin API attach of an Enterprise Frontier Safeguards (EFS, beta) Google Cloud Storage bucket to something set up for the whole organization. The first means a Business Associate Agreement (BAA) is in place: turn EFS on in the Claude Console and select the checkbox about protected health information. The second means your organization's policy refuses the request, for example because it requires Anthropic Human Review, and the policy has to be changed first.